Rhizome AI, a regulatory research plugin in the Claude Marketplace, names four customer uses in its listing. Customers use Rhizome to build regulatory strategies, to understand clinical expectations, to keep an eye on competitive intelligence, and to write and review HA-facing documents, meaning documents directed at a health authority (HA) such as the FDA or the EMA.